A hotel group is about to roll Claude out across the Slack workspaces of twelve properties, and its developer wants one script call to set the company-wide baseline that all of them fall back on. He finds operations for updating a channel and a workspace, but nothing broader.

The gap is real. The Claude Tag API, a beta available only to Claude Enterprise organizations, doesn't change the organization's Slack defaults, the broadest of the three levels at which Claude Tag settings exist. An organization owner edits those defaults in claude.ai, mostly on the **Slack** page of the Claude Tag admin settings at https://claude.ai/admin-settings/claude-tag/channels/slack.

The rollout therefore has two parts. The owner sets the baseline by hand in claude.ai, and the script uses Update Slack Workspace and Update Slack Channel for the two nearer levels, where a property differs from the baseline.